# Court Delay in India and the Work of Adalat AI

Adalat AI is a legal-tech nonprofit based in India that builds justice technology for courts across India and the Global South. It supports judges and court staff with real-time multilingual speech-to-text and AI-powered translation, both running on Adalat's own models. Its co-founders include Utkarsh Saxena, the CEO, and Arghya Bhattacharya, the CTO. Anthropic's customer case study on the organization describes two problems behind its work.

**Delay.** The case study puts India's pending court cases at more than 50 million and the average time to resolution at more than 12 years. At the current pace, it says, clearing the backlog could take centuries. People awaiting trial account for 76% of the country's prison population. Judges are scarce as well: India has roughly 20 per million people, while developed countries have 150–200.

Saxena's argument is that small savings of judicial time add up across the system. "Even saving 30 minutes a day per judge, multiplied across 4,000+ courtrooms, is equivalent to adding hundreds of judges to the system without hiring a single one," he said.

**Information access.** The second problem falls on litigants, the people who are parties to a case. According to the case study, most court portals combine non-intuitive navigation, multiple CAPTCHAs and content that is overwhelmingly in English. This makes them effectively unusable for low-income or non-English-speaking communities, and families often have no idea what is happening in their own cases.